Capacity constraints in Claude are periods when the infrastructure faces high system-wide demand. They do not appear on Claude's status page, because they represent normal load management rather than technical problems. Such issues are temporary and typically resolve as demand patterns shift throughout the day. A user who sees the capacity constraints message should try again in a few minutes instead of expecting a status page entry.